Reading through advice on adding an AI agent to his team, a veteran project manager named Olu grumbles that none of it is new: write decisions down, give each job one owner, agree on a measurable goal, hold a weekly retro. His team has skipped half of these for years and coped. Claude Academy's course Building Effective Human-Agent Teams agrees with the first half of his complaint. Most of these practices were healthy team habits long before agents, but agents make them costlier to skip. One reason appears in its checklist: for an agent, whatever isn't written down and accessible doesn't exist. Olu's practical step is to adopt the skipped habits as the agent joins, beginning with posting meeting and DM decisions the same day.